On a batch of Windows PCs configured with Microsoft's security baseline for Edge, staff have installed Anthropic's browser extension and signed in correctly, yet Claude can't use the browser. Greg, the systems administrator, finds that their Mac colleagues have no trouble.

On Windows, Claude Desktop on third-party (3P) connects to the Claude in Chrome extension through a native messaging host, which it registers separately for each user. The browser policy `NativeMessagingUserLevelHosts` governs such hosts, and Microsoft's security baseline for Edge disables it. With the policy disabled, the browser ignores the host, and Claude has no connection.

Greg allows the connection by enabling `NativeMessagingUserLevelHosts`. The change has a side effect that he should weigh: the browser can then also use per-user hosts that other programs register.